A new civics teacher's plan says only "monitor students" for assessment, and her groups have been fixed since September. Her mentor asks how she will know when a student is ready to move. Rule R5 in the social studies reference of Anthropic's `k12-lesson-differentiation` skill covers both gaps. The formative check must be a concrete mid-lesson or end-of-lesson prompt to gauge readiness; a tiered exit ticket counts, while "monitor students" does not. Flexible-grouping language ties tier assignments to this lesson's evidence and makes them explicitly revisable based on what the formative check reveals, rather than treating them as static ability tracks. The check goes in the teacher plan and each per-level worksheet, and the grouping language goes in the teacher plan.